**Porting guide: a timing hook from Python to TypeScript**

Teams that move a Claude browser agent between Anthropic's SDKs can carry their hooks across. The browser toolset is in beta in both languages. Here `MyBrowser` is a driver (the class that operates the browser) serving three members, or toolset actions, and `log` is the team's logger.

The Python original times each call:

```python
import time


class TimedBrowser(MyBrowser):
    def execute(self, context, name, input):
        started = time.monotonic()
        result = super().execute(context, name, input)
        elapsed_ms = (time.monotonic() - started) * 1000
        call_id = context.tool_use.id if context.tool_use else "-"
        log.info("%s %s %.0fms", call_id, name, elapsed_ms)
        return result
```

The TypeScript port follows:

```typescript
import type { BetaToolsetCallContext } from "@anthropic-ai/sdk/helpers/beta/toolsets";
import type {
  BetaBrowserMemberInput,
  BetaBrowserMemberName
} from "@anthropic-ai/sdk/resources/beta";

class TimedBrowser extends MyBrowser {
  protected override async execute(
    ctx: BetaToolsetCallContext,
    name: BetaBrowserMemberName,
    input: BetaBrowserMemberInput
  ) {
    const started = performance.now();
    const result = await super.execute(ctx, name, input);
    log.info(`${ctx.toolUse?.id ?? "-"} ${name} ${Math.round(performance.now() - started)}ms`);
    return result;
  }
}
```

Four details change. The clock moves from `time.monotonic()` to `performance.now()`. The method becomes `async`, and the parent call is awaited. The call ID lookup becomes `ctx.toolUse?.id ?? "-"`. The arguments gain types from two paths: the context type lives under `helpers/beta/toolsets`, while the name and input types live under `resources/beta`.

Member settings port by syntax alone. For a class that also implements `read_console`, Python's `configs={"read_console": {"enabled": True}, "navigate": {"enabled": False}}` becomes `{ configs: { read_console: { enabled: true }, navigate: { enabled: false } } }`. Unchanged members stay out of both.

One side effect is the same in both languages. The hook only logs, yet overriding `execute` leads the SDK to offer Claude every member that's on by default. `TimedBrowser` can still serve just three, so turn the rest off in `configs` before the first run.